Rows belonging to a single version of a hillclimb eval do not always share one `row.model` value. When two or more distinct values occur, `report.html` marks that version with a chip reading "mixed". The distinct values are kept in the hillclimb/v2 `state.json` on the version's `Variant` object, either as one string or as an array of strings, in the optional field called `model`.

```ts
{
  id:     string,
  model?: string | string[],
}
```